A streamed response from the Claude Messages API reports six kinds of progress. The message opens with its metadata (`message_start`), a content block begins (`content_block_start`), and content arrives incrementally (`content_block_delta`). Then the block finishes (`content_block_stop`), message-level updates bring the `stop_reason` and usage (`message_delta`), and the message is complete (`message_stop`). TypeScript code tells them apart by switching on `event.type`.